`type` and `display` are the two keys in this value of the Claude Messages API's `thinking` parameter, and each has its own job in a streaming request:

```json
{"type": "adaptive", "display": "summarized"}
```

With `type` set to `"adaptive"`, the request uses adaptive thinking, in which Claude determines whether to think. With `display` set to `"summarized"`, the thinking deltas carry a summary of Claude's reasoning. Many models omit that summary by default: `"omitted"`, which streams no thinking text, is the default on Claude 4.7 and later models and on Claude Mythos Preview.